**Fetching a prompt from an MCP server**

When a Model Context Protocol (MCP) client needs one of the prompts that a server provides, it sends a JSON-RPC request that carries `jsonrpc: "2.0"` and an `id`. Under specification version 2026-07-28, the `params` object of that request cannot be omitted, and it must follow the `GetPromptRequestParams` type. The method name to put in the `method` field is `"prompts/get"`, and the schema calls the whole message `GetPromptRequest`.

```ts
interface GetPromptRequest {
  jsonrpc: "2.0";
  id: RequestId;
  method: "prompts/get";
  params: GetPromptRequestParams;
}
```